MCP Apps is an optional, backwards-compatible extension to the Model Context Protocol under SEP-1865 (created 2025-11-21). It is not active by assumption: clients and servers must explicitly negotiate it through MCP's extension capabilities mechanism. SEP-1865 has Final status and documents the design as accepted, with the current MCP specification and changelog serving as the authority on requirements.